Water rights questions at an agricultural cooperative land on one in-house attorney, who spends most of each week reading decisions and statutes before he can advise on anything. A developer on the cooperative's operations team collects the texts into shared folders, which saves downloading but no reading.

Claude can help with legal research by quickly analyzing large volumes of case law, statutes and legal commentary. Working through such material, it can identify relevant precedents, extract key legal principles and summarize complex legal arguments.

The developer can build a tool that gives Claude the collected texts and asks for those three outputs on the attorney's question, with a prompt instruction to include citations so that he can verify each point. This can significantly speed up research and leaves a legal professional free to focus on higher-level analysis and strategy development, such as deciding how the cooperative should respond.